Limiting how many telemetry destinations Terraform fetches is the job of `max_items`; with no value or a value of 0, every item is fetched. Extra `anthropic-beta` header values go in `betas`, and they are sent on top of the provider-level `betas`. Narrowing the results to certain workspaces uses `workspace_ids`. None of the three is required. Together they make up the optional arguments of `anthropic_beta_telemetry_destinations`, a data source in the public beta Anthropic Terraform provider.